**A new model choice for Bedrock, Vertex and Foundry users**

People who run Claude Code through Bedrock, Vertex or Foundry got one more entry in `/model`, the command for choosing a model, on December 7, 2026. It came with version 2.1.339, and `claude --version` shows whether an installation has reached that release. The model that was added for those platforms is Haiku 5.5.